**Q: I've been passing "haiku" when my email-agent listener classifies messages because I figured it's the quick option. Is that the recommended choice?**

It is. The listener-creator skill in the email-agent demo of Anthropic's claude-agent-sdk-demos repository recommends, as its performance best practice, using the "haiku" model for fast AI classification. The skill says this typically takes under 1 second ("< 1 second typical"). It identifies the model only by that short name.

A listener, which is a TypeScript file that reacts to email events, sets the model in the `model` field of the object passed to `context.callAgent()`, alongside `prompt` and `schema`:

```typescript
model: "haiku" // or "sonnet" or "opus"
```

The skill shows "sonnet" and "opus" as the other values for that field.